**Q: I keep seeing an "Owkin" connector mentioned for Claude. What does it actually hook Claude up to?**

It connects Claude to Pathology Explorer, an AI agent built by Owkin. Owkin makes AI agents for biology that aim to speed up drug discovery and to de-risk and accelerate clinical trials. Pathology Explorer works on H&E pathology slides from the TCGA database and turns them into granular insights that you can query by asking Claude questions. The intended uses are drug discovery, drug development and clinical research. Technically, the integration depends on Claude's support for remote connectors, which is how Claude reaches Owkin's agent.